A grant-finder for nonprofits asks for results in a fixed JSON shape and uses server tools along the way. Sometimes it receives a refusal without a backup attempt, and its own retry then fails with a 400 error.

Server-side fallback on the Claude API (beta, header `server-side-fallback-2026-07-01`) can stop here when structured outputs or strict tool use are involved and the requested or a fallback model is later than Claude 5.5. Streaming or not, a refusal that follows schema-mismatched output can get no further attempt.

The fallback credit token, used for your own retry, depends on that output. After a tool call, the refusal carries none. After JSON output, redeeming it can return 400. The handler then branches:

- No server tool ran: send the request again without the token.
- A server tool ran: return the error to the caller, since a retry runs and bills the tool again.